**Where do linked billing errors come from?**

*New to Claude Platform OAuth linked billing (beta). I assumed the Claude API would report every failure. Where should my handlers actually look?*

Two services report errors, depending on the stage. While you link a customer, `auth.claude.com` returns them. While you bill a customer, the Claude API does.

Linking errors reach your app in one of two spots: on your redirect URI, or in the response from the code exchange. Handle both, since watching only the redirect misses refusals at the exchange.

Whichever spot it arrives in, a linking error means the attempt made no connection. A connection is the record tying a customer's Claude organization to one of your app's user profiles, so don't record a new link after such an error.